**Can I leave a bad answer key alone since it hurts every variant equally?**

*A few expected values in my Claude eval are wrong. Regenerating baseline outputs is slow, so I'd rather ignore it and start tuning.*

Fix it first, and you won't need to regenerate anything. A wrong rubric or wrong expected value is a measurement error, and leaving it in place sends every hill-climbing round chasing a harness fix for a problem that lives in the grading. Correct the rubric or the ground truth, then re-grade the baseline in place by running only the judge again over the stored baseline transcripts. The model isn't re-run, so the slow part you're worried about is skipped. Finish the re-grade before round 1.